**Learning to trust long, hands-off Claude Code sessions**

A developer who wants Claude Code to work for a long stretch without being watched needs four skills: steering the session, configuring Claude, automating repeated jobs, and verifying the output. Claude Academy teaches these together in one course built around that sequence. Its name is Claude Code in Action, and its address is academy.claude.com/courses/claude-code-in-action.